**Adding a Stop button to my Claude Managed Agents app. If I send the interrupt, that kills any workflow run too, right?**

No. In Claude Managed Agents (beta), the `user.interrupt` event stops the agent while it runs, but it does not end any workflow run. Your Stop button should therefore not report a workflow run as ended just because the interrupt was sent.

The other controls in your app map to different user events. A chat input sends `user.message`, which carries a user message with text, image, or document content, so an attached screenshot or document uses that same event type. To give the agent a goal, send `user.define_outcome`, which defines an outcome for the agent to work toward.